On the Edit key policy screen of the AWS KMS Create key wizard, a developer for a moving company's inventory-estimate chatbot starts pasting her statements underneath the text already in the editor. She is creating a customer-managed encryption key (CMEK) for a workspace on Claude Platform on AWS.

She should click **Edit** and replace the whole policy with her own rather than add to it. Her key policy is the source of all access: one statement gives the AWS account full admin control (`kms:*` for `arn:aws:iam::<AWS_ACCOUNT_ID>:root`), and two others grant the service principal `aws-external-anthropic.amazonaws.com` what it needs, each limited by an `aws:SourceArn` condition.

For the same reason, the two earlier permission screens stay blank. No key administrators are selected, no key users are selected, and nothing goes under **Other AWS accounts**.